Devon markets an online furniture store. He already looks at his unpaid posts through Claude, and now he wants his advertising campaigns there as well. He can't find them among the connected accounts and wonders whether something is broken.

Nothing is broken. The connector he uses, Windsor.ai for Social Media, connects only social sources: Instagram, Facebook, TikTok, YouTube, LinkedIn, Threads and Google Business Profile accounts. Its Claude marketplace listing gives the reason for the narrow scope: "It connects only your social sources, so tools stay on task." Paid ads are handled elsewhere. Devon has two choices for them. He can add Windsor.ai for Paid Media, or he can add the main Windsor.ai connector. Windsor.ai for Social Media remains his workspace for the organic, unpaid side of the store's social presence.